**Changing a Claude Code setting from the prompt**

Any Claude Code setting can be changed by typing one line at the prompt, whether the session is interactive, run with `-p` (print mode), or used through Remote Control. Typing `/config thinking=false`, for instance, assigns the value `false` to the key `thinking`. To find out which shorthand keys exist, a user runs `/config --help`, available since 2.1.183. The assignment form itself arrived in 2.1.181 and is written generically as `/config key=value`.